**Q: Our Zoom App renders a bit differently on Mac than on Windows. Does Zoom use the same browser everywhere?**

It doesn't. The Zoom Apps architecture reference in the partner-built Zoom plugin (Anthropic's knowledge-work-plugins repository) says that the embedded browser, which runs your app inside the Zoom client, uses a different engine per platform. Windows runs WebView2, which is Chromium-based and described as modern with good DevTools. macOS runs WKWebView, built on WebKit, so expect Safari-like behavior there. On mobile, iOS uses WKWebView and Android uses WebView, both with a mobile viewport. Some surfaces use CEF (Chromium Embedded), and camera mode is one of them.